`egress.cmaServer` tells the `cma-sandboxes` Helm chart where the Claude Managed Agents (CMA) server is. Sandboxes on Kubernetes dial that server directly for every session, so one on a private address falls inside the private ranges that the chart's egress policy excludes and is blocked. The setting's `cidr` form (a private address outside the cluster, such as `10.20.0.5/32`) or `pods` form (a server in this cluster) opens the path through a separate policy named `cma-sandbox-to-server`.